**Opening the Permission mode setting in each Claude app**

**Permission mode**, if the message box has it, decides for a whole conversation whether Claude asks before using a connector tool set to **Needs approval**. In claude.ai and the Claude desktop app, select the message box button that shows the current mode, **Manual** or **Auto**, to open the **Permission mode** menu. In Claude for iOS and Android, select **+**, where the **Permission** row shows the current mode. Select that row, then **Manually approve** for **Manual** or **Automatically approve** for **Auto**.